Questions about how to use `Output<T>` or `apply()` in Pulumi, requests to create `ComponentResource` classes, and the need to refactor resources all point to the same skill in the Pulumi plugin for Claude. General work on Pulumi TypeScript/Python programs, whether writing, reviewing or debugging them, does too. The skill meant for these cases is `pulumi-best-practices`.